# Questions about Claude Cowork permissions on Team and Enterprise plans

**What are the permission modes called?**
Claude Cowork has "Manually approve" (Manual, previously "Ask before acting"), "Automatically approve" (Auto), and "Skip all approvals" (Skip, previously "Act without asking"). They govern when Claude asks before acting, for example before using a connector. The mode selector in the chat box changes the mode at any time.

**Who decides whether Auto is offered?**
The admin does. On Team and Enterprise plans, the admin controls both Auto's availability and whether new tasks start in it. When it is off, members don't see it in the selector.

**Which mode does a new conversation start in?**
In the new Claude experience, which combines chat and Cowork, the message box offers Auto and Manual. Auto is rolling out as the default on Team, as well as on Pro, Max, and Ultra. Enterprise defaults to Manual, except in the Cowork side panel in Chrome. Someone whose last choice in a browser or app was Manual keeps starting in Manual there, and someone who hasn't chosen gets the default.

**Does "Always allow" on a connector tool always hold?**
It may not. An organization can require per-task approval for write-capable connector tools.

**Where does a member choose connectors?**
Members use the "+" menu in the chat box or Customize > Connectors (claude.ai/customize/connectors) to control which connectors Claude can use.

**Does Auto involve screenshots?**
When Claude uses a browser or the member's computer in Auto, the automated check reviewing its actions can view the latest screenshot. Anthropic can retain a copy in its record of that check.